**Design note: a policy drift dashboard for Claude Code**

*Goal.* Show which machines resolved managed settings that differ from the rest, using the OpenTelemetry event `claude_code.managed_settings_resolved`, which requires Claude Code v2.1.274 or later.

*Primary grouping.* Group by `managed_settings.resolved_sha256`. Claude Code serializes the resolved settings as JSON with recursively sorted keys and no whitespace, then hashes them before redaction, so two machines with one digest resolved the same managed settings. The digest requires `OTEL_LOG_MANAGED_SETTINGS=1`, an opt-in that exists because a short policy can be recovered by hashing guesses. The dashboard needs a "no digest" bucket, since the attribute is also missing on `refused` events and when no managed settings resolved.

*First explanatory column: sources.* `managed_settings.sources` lists sources from highest priority down. Label the values as follows:

* `"remote"`: server-managed or gateway-delivered settings
* `"plist"`, `"hklm"`: MDM or OS-level policy
* `"file"`: managed settings files and drop-ins
* `"parent"`: settings from an embedding host
* `"hkcu"`: the Windows HKCU registry value, when Claude Code selects it

*Second column: behavior.* `managed_settings.source_behavior` holds the `managedSourcesBehavior` value that Claude Code read, `"first-wins"` or `"merge"`. Because `"first-wins"` is also reported when no source sets the key, the column can't separate an explicit choice from the default.

*Third column: policy helper.* `managed_settings.helper.state` describes the helper that the selected MDM or file source configures. Show `"ok"` as healthy, since the helper's output then serves as the managed settings. Show `"none"` as neutral, because it means either no helper is configured or its source isn't an MDM policy or managed settings file. Flag `"bad_path"`, `"not_a_file"`, `"exit_nonzero"`, `"timed_out"`, `"oversize"`, `"parse_failed"`, `"envelope_invalid"`, and `"schema_rejected"`, each of which means the last run failed.